**I assumed the Ultipa MCP server for Claude only deals with individual databases and knows nothing about my account. Is that so?**

No, it has account-level and status tools too. The Ultipa Model Context Protocol (MCP) server in the Claude marketplace lists `get_account` for account information, `get_enterprise_status` and `get_trial_status` for enterprise and trial status, and `get_operations_lock` for the operations lock. These four are separate from the tools that list or operate particular instances, and they fit the listing's broader claim that you can view metrics and billing for Ultipa through natural language.